**Questions and answers: getting to know a model and checking its work**

These answers come from the conversation among Boris Cherny of Anthropic, Rahul Sengottuvelu and Austin Ray in the Ramp episode of Office Hours with Boris Cherny.

**How did Ramp's CTO check code he had never read?**
With data. When Sengottuvelu got access to the model Fable, one of the first things he sought was a use case he could verify empirically. His conditions were a large body of Fable-written code that he had not read, a location outside the product, and the ability to produce a lot of data about its behavior. CI, in Ramp's testing suite, met them. He reported a few weeks of shadow running, alongside the implementation then in use, during which the new code was consistently faster.

**What setup does Austin Ray think teaches the most about models?**
A vanilla one. Ray, a Staff Software Engineer at Ramp, works in iTerm2 across many panes with no IDE. His Claude Code configuration is barebones, with a simple CLAUDE.md and not many plugins, skills or MCPs. He makes a good amount of use of subagents and adversarial review.

**Does a higher thinking setting mean the model always thinks more?**
Not in Cherny's mental model. The creator of Claude Code describes test time compute as rising from low through medium, high and extra high to max. A setting marks the most thinking the model can use, and it will not always use all of it.

**What comes after max?**
For Cherny, dynamic workflows are "just the next level." In these, Claude orchestrates a bunch of subagents.